A monthly $500.00 cap on a single user takes three lines of Terraform arguments: the amount in cents for USD, the user the cap covers, and the reset window.

```terraform
amount = "50000"
scope  = { user = { user_id = "user_01WxYzAbCdEfGhJkMnPqRsTu" } }
period = "monthly"
```

The user ID shown is only a sample. These lines form the body of the example that the Anthropic Terraform provider's documentation gives for its `anthropic_beta_spend_limit` resource.